**What outputs does the user-research skill in Anthropic's Design plugin list? Just a final report?**

A report is only one of four. The user-research skill, which ships in the Design plugin of Anthropic's knowledge-work-plugins repository, names these deliverables:

- **Research plan**: objectives, methods, timeline and participants.
- **Interview guide**: questions, probes and activities.
- **Synthesis report**: themes, insights and recommendations.
- **Highlight reel**: key quotes and observations.

The synthesis report is the closest thing to a final report, since it holds the themes, insights and recommendations. Key quotes and observations have their own deliverable, the highlight reel. The remaining two set up the study: the research plan says what it aims for, how, when and with whom, and the interview guide holds what is asked and done in a session.